An endpoint manager looks after a large fleet of agency laptops. When she hears that a new AI desktop application is coming, her first question is practical: can it go out through the same tooling she uses for other software?

The Claude for Government Desktop application deploys through standard agency MDM platforms. MDM stands for mobile device management, the systems that IT teams use to manage devices and distribute software to them. If her agency runs a standard MDM platform, that is the route for the rollout. The application is the one through which Anthropic made Claude Code and Claude Cowork available in public beta on July 7, 2026. The device matters in another way as well, because conversation history in Claude for Government Desktop is stored locally on the agency-managed device.